Text from fetched web pages takes up tokens in the context, and the Claude Messages API offers a way to bound that amount. The bound is a rough one rather than an exact count, and binary content, PDFs for instance, is exempt from it. Any number from 1 upward is accepted. On the `web_fetch_20250910` web fetch tool, this optional limit is called `max_content_tokens`.

```json
"tools": [
  {"type": "web_fetch_20250910", "name": "web_fetch", "max_content_tokens": 10000}
]
```